A parking garage operator wants drivers stuck at the exit to be able to message an assistant that raises the barrier. The developer writes the barrier controller's address into the prompt and waits for Claude to contact it. The barrier stays down.

Claude never runs an operation on its own. With tool use on the Claude API, the model emits a structured request, the application's code or Anthropic's servers carry it out, and the result flows back into the conversation.

Raising a barrier is application-specific logic, so it belongs in a client-executed tool. The developer writes a schema for the operation and includes it in the `tools` array. Each call is then a round trip: Claude asks through a `tool_use` block, the garage's code executes, the code reports back in a `tool_result` block, and Claude continues. Driving that loop is the application's job.